Before writing any code for a veterinary clinic's appointment-reminder bot, its sole developer wants a list of every way a program can prove its identity to Claude. Claude Platform's Authentication documentation compares four methods: signing in with the CLI, Workload Identity Federation, App Attest and API keys.

While she builds on her own machine, signing in with the `ant` command-line tool is the recommended choice for local development:

```bash
ant auth login
```

A browser opens, and on first sign-in she picks a workspace, after choosing an organization if she belongs to several. Anthropic's SDKs and the CLI then use those credentials automatically, unless `ANTHROPIC_API_KEY` is set. Once the bot moves to CI or to a server with an identity provider, Workload Identity Federation is the method to set up. An API key, exported as `ANTHROPIC_API_KEY`, is another option, and App Attest completes the list of four.